When the create-cowork-plugin skill reaches its Phase 4 implementation step, it has three ready-made plugin structures to use as templates. They rise in complexity from one skill alone, to skills plus MCP, to a plugin that combines skills, agents, hooks and MCP. These are labelled minimal, standard and full-featured, and each is given as a complete structure. All three are kept in `references/example-plugins.md`, inside that skill's folder in the cowork-plugin-management plugin of the anthropics/knowledge-work-plugins repository on GitHub.